Before a season starts, a sports analytics engineer named Tomasz wants a blank document reserved for each team in a memory store on Amazon Bedrock. He has been planning to fill them with a dummy word, and he also has one very long scouting file to load.

The Claude API's beta Create a Memory endpoint on Amazon Bedrock (`POST /anthropic/v1/memory_stores/{memory_store_id}/memories`) needs no dummy word. Its `content` body parameter holds the UTF-8 text of the new memory, and passing `""` creates an empty memory:

```json
{
  "content": "",
  "path": "/teams/north/notes.md"
}
```

For the long file, the size limit matters: `content` has a maximum of 100 kB, which is 102,400 bytes. The limit is counted in bytes, so Tomasz measures the UTF-8 encoded size and splits anything larger across several memories, each a text document at its own path.